Finance teams can move from manual processes to intelligent risk management, and from entry-level analysis up to advanced predictive modeling, according to Anthropic. Support teams, it says, can triage tickets, answer complex inquiries, and run multi-step workflows while keeping the context and conversational tone that customers expect. Anthropic gives these as the financial analysis and customer support use cases for Claude on Google Cloud.